**Q: My impression is that the third-party research in the Marketing plugin's competitive-brief skill stops at review sites, analysts and the press. Is that all?**

No, the list goes further. Anthropic's competitive-brief skill, in the knowledge-work-plugins repository, names four more kinds of secondary (third-party) source. Social listening covers mentions, sentiment and share of voice across social platforms. SEO tools provide keyword rankings, organic traffic estimates and content gaps. Financial filings, which apply to public companies, show revenue, growth rate and investment areas. Community forums such as Reddit and Discourse, together with industry chat groups such as Slack communities, are listed for user sentiment.